**Q: I run the network layer for our platform team. What routing problem was the MCP header proposal, SEP-2243, actually trying to fix?**

When SEP-2243 was created on 2026-02-04, Model Context Protocol (MCP) implementations over HTTP kept all routing information inside the JSON-RPC payload. That made two kinds of infrastructure work harder. A load balancer that wanted to route on something like region or tool name had to terminate TLS and then parse the entire JSON body to find it. Proxies and gateways could not make routing decisions at all without deep packet inspection.

The proposal's answer was to expose key fields in HTTP headers on the Streamable HTTP transport, so standard network equipment can handle MCP traffic through existing, well-supported mechanisms. SEP-2243 is now Final, and the current MCP specification governs later changes.